An application that still declares `computer_20250124` for desktop control has no platform where Claude Sonnet 5.5 will accept it. One that declares `computer_20251124` has Amazon Bedrock, which continues to take that version for the model, but meets a 400 on Google Cloud and the Claude API. On those two platforms the only computer use form for Claude Sonnet 5.5 is the computer toolset, `computer_toolset_20260801`.